**Agent methods missing on my cloud client**

*Rust SDK. I figured every cloud platform client mirrors the main one, but mine doesn't seem to offer the Claude Managed Agents calls. Is my setup broken?*

Check which platform client you built. Among the Rust SDK's clients for cloud platforms, exactly two carry the Managed Agents methods: `platforms::aws` and `platforms::google_cloud`. Any other cloud platform client lacks them, so the clients do not all mirror one another on this feature.

On either of the two supported clients, the Managed Agents methods are the beta ones under `client.beta()`, for example `client.beta().agents()` and `client.beta().environments()`. If your project goes through a cloud platform and needs Managed Agents from Rust, it has to use one of those two clients.